The `/matter-update` skill in Anthropic's litigation-legal plugin adds dated entries to a matter's `history.md` file but does not edit entries that are already there. When something recorded earlier needs fixing, the correction takes the form of a new entry, which references the prior one and corrects it. Editing past history is named explicitly among the things the skill does not do.